Forget `max_tokens` in a Claude API request and the 400 response tells you which field is absent, provided that you read the right level of the JSON.

```json
{"type": "error", "error": {"type": "invalid_request_error", "message": "max_tokens: Field required"}, "request_id": "req_..."}
```

For the identifier of the request, read `request_id` at the top level. For the specific error type and the explanation, step into the `error` object, where `type` is `invalid_request_error` and `message` is `max_tokens: Field required`.